Rotating the Claude API key is a quarterly chore at a car-wash chain. The key is pasted into five back-office services, and someone always misses one. Those services already have identities in Microsoft Entra ID, and the developer would rather have them authenticate with those.

Workload Identity Federation, launched on May 4, 2026, makes that possible. Instead of long-lived static API keys, workloads authenticate to the Claude API with short-lived OIDC tokens issued by their own identity provider. Supported providers include Microsoft Entra ID, AWS IAM, Google Cloud, GitHub Actions, Kubernetes, Okta and SPIFFE, among others.

The setup has two parts. In the Claude Console, the developer configures the issuer, here Entra ID, and the federation rules. From then on, the SDK handles token exchange and refresh automatically, so the services need no renewal code of their own.